**If an MCP tool parameter is marked with `x-mcp-header` but the call doesn't include that argument, should my client send an empty header?**

No, leave the header out. In Model Context Protocol (MCP) revision 2026-07-28, `x-mcp-header` marks a parameter in the tool's `inputSchema` for mirroring into an `Mcp-Param-{name}` HTTP header. A Streamable HTTP client finds the value by reading the call arguments at the annotated property's exact path, which is the chain of `properties` keys leading to it from the schema root. For a nested property, the client follows that same chain through the arguments.

When no value is present at that path, the `Mcp-Param-{name}` header is omitted from the request.